**Pipeline jobs that never wait for an answer**

A CI job has nobody at the keyboard, so a permission prompt would leave it hanging. Claude Code can instead turn every would-be prompt into a denial, which means an MCP deployment tool outside the allowlist gets rejected and the run moves on. Calls approved by a PreToolUse hook still execute, giving hooks a way to let specific actions through. This behavior comes from passing `--permission-mode dontAsk` to `claude -p`.